When code reads the response from listing user profiles on the Claude API, it needs two things: the profiles themselves and a signal of whether more remain. The beta endpoint `GET /v1/user_profiles` puts the current page's profiles, typed as `BetaUserProfile`, in the array named `data`. The continuation signal is `next_page`, which holds a string cursor for the next page and becomes `null` once the results are exhausted.